An appliance retailer routes support emails with Claude, which marks each one as a warranty claim or not. The developer has a labeled test set with both kinds and a script that prints a single pass percentage. His manager asks how many real claims get missed, and the script cannot say.

For a classification task, an eval built with `/claude-api build-eval` uses the confusion matrix, the breakdown of predicted labels against true ones, and reports five separate numbers:

- **Overall accuracy:** the share of all emails labeled correctly.
- **Precision:** of emails marked as claims, the share that are claims.
- **Recall:** of real claims, the share that were caught.
- **Specificity:** of non-claims, the share correctly left unmarked.
- **False-positive rate:** of non-claims, the share wrongly marked.

Recall answers the manager's question. This approach depends on the dataset having labeled positive and negative cases.